Self-hosted sandboxes in Claude Managed Agents, a beta feature, are provider-neutral. The piece you operate is an environment worker, a process that claims queued sessions from a `self_hosted` environment, runs Claude's tool calls locally, and posts the results back to Anthropic. That worker can be built on any sandboxing platform, and Anthropic's self-hosting guidance is written with that in mind. Some providers, such as Daytona and Modal, publish guides for their own platforms, but nothing restricts the worker to a listed provider.